**Fetching a deployment run with AWS credentials**

An AWS access key ID, secret access key, session token, region and workspace ID together authenticate and direct a request for a Managed Agents deployment run, which is the record of a single deployment execution. The curl options `--aws-sigv4` and `--user` handle SigV4 signing:

```bash
curl https://aws-external-anthropic.$AWS_REGION.api.aws/v1/deployment_runs/$DEPLOYMENT_RUN_ID \
    -H 'anthropic-version: 2026-10-21' \
    -H 'anthropic-beta: managed-agents-2026-04-01' \
    --aws-sigv4 "aws:amz:$AWS_REGION:aws-external-anthropic" \
    --user "$AWS_ACCESS_KEY_ID:$AWS_SECRET_ACCESS_KEY" \
    -H "x-amz-security-token: $AWS_SESSION_TOKEN" \
    -H "anthropic-workspace-id: $ANTHROPIC_AWS_WORKSPACE_ID"
```

This is the Claude Platform on AWS form of the beta Get Deployment Run call.